**Q: SOCKS proxy with Claude Desktop on 3P: will the agent use it?**

No. Claude Desktop on 3P hands only `http://` and `https://` proxies to the agent, which is the Claude Code engine that runs each session in the Claude and Code tabs. If the OS settings or the PAC (proxy auto-configuration) script answer with a SOCKS proxy, the app skips that answer. The agent then does one of two things: it connects directly, or it goes through the last `http://` or `https://` proxy named for the inference endpoint since Claude Desktop started. This limit holds however the proxy is chosen, so agent traffic that has to be proxied needs an `http://` or `https://` proxy.